Vault archival cascades. In Claude Managed Agents (beta), a vault groups the credentials of one end user, and archiving it with `POST /v1/vaults/{id}/archive` reaches every credential inside. The stored secrets are purged, while the records are retained so they can be audited. Webhook subscribers see the cascade directly: the platform emits `vault.archived` for the vault and a `vault_credential.archived` event for each credential it held.